A documentation assistant built on Claude Managed Agents (beta) might need its page fetches confined to the company's docs site, no matter which kind of environment runs it. Environment networking cannot provide that everywhere, because self-hosted environments and `unrestricted` networking leave `web_search` and `web_fetch` unlimited. Per-tool settings do work in both environment types: `allowed_domains` or `blocked_domains` restricts a tool, and `enabled: false` turns it off. These settings belong to the agent toolset.